The product images in the anthropics/commerce-agents retail storefront, stored in `examples/retail/storefront-web/public/products/`, were curated so that no real brand, logo or identifiable person appears in them. ACME's products are fictional, and each image illustrates the category of its product without depicting the product itself. `AR-1501.webp`, for instance, is assigned to the ACME Paws Orthopedic Memory Foam Dog Bed, Large, and stands only for that product's category. The directory's `IMAGE-CREDITS.md` states both the curation rule and this limit on what the pictures show.